Why did the original model's refusal reach the user when a second model was supposed to step in? One likely place to look is the outgoing request. A Claude API call that names the beta but omits `fallbacks` runs exactly as it would without the beta. A call that has the field still stays put unless the refusal came from a safety classifier, and a refusal in an excluded category is returned as it is. Both checks apply to server-side fallback, which is in beta on the Claude API.